The Managed Agents architecture of the shopping agent in Anthropic's commerce-agents repository has three parts: the host app, the hosted agent and the business's own infrastructure. The app sends `user.message` events to the hosted agent and gets `agent.message` and `agent.custom_tool_use` events in return. For commerce data, the hosted agent calls `storefront-mcp-server`, which runs on the business's infrastructure over a `StorefrontBackend`. That call uses MCP over HTTPS, with a credential taken from a vault.